Someone who keeps data in Teable projects and wants to handle it from Claude can add a marketplace plugin for that job. The supported work covers looking through tables and their fields, querying records, and creating, updating or deleting them. Read-only SQL is available, as is access to the remainder of the Teable API, and Teable apps can be built on the local machine using the `teable` command-line tool. The plugin is named Teable, and its developer is Teable itself.